Responding to a Safety Case on Claude Platform on AWS closes it, and IAM permits that step through `RespondToAccountComplianceReviewCase`. Message content is a separate permission in the Safety Cases API, where teams review what automated safety monitoring flagged. A reviewer who must see the prompts and responses of those messages needs `RevealAccountComplianceReviewItem`, because none of the other Safety Cases actions authorizes reading them.